`NOTHING FOUND` is a read status in the estate-and-tax-brief skill of Anthropic's Claude for Financial Advisors plugin. It means the system was reached, was searched and holds nothing for the household, so the read is never re-dispatched. The matching part of the brief says "Nothing found in [system] for [household] — searched [what the read reports it searched]". Three other treatments are ruled out: the placeholder sentence, which says the system couldn't be reached; a "— pending" marker, which says data is still to come; and a candidate question, which says someone else was found.